**Same feature on another cloud, and no archive to fetch from**

A film-subtitling vendor serves some studios through AWS and others through Google Cloud. Its developer wants the fast translation agent to consult a stronger model in both places, and he assumes he can download past guidance from Anthropic next month.

The Claude advisor tool lets a faster executor model get strategic guidance from a higher-intelligence advisor model. It is available in beta on the Claude API, on Claude Platform on AWS, and on Claude Models on Google Cloud (Anthropic managed), with the beta header `advisor-tool-2026-03-01`.

The download plan does not work. The advisor model's output is returned in the API response, and nothing is stored server-side after that response, so any copy has to come from the response itself. The feature is eligible for zero data retention (ZDR), with restrictions that apply to Covered Models.